A web editor at a regional museum keeps exhibition descriptions, artist biographies and event details as structured content in Sanity. She already drafts text with Claude and is tired of copying material between the chat and her content system. She wants to work on the stored content from the same conversation.

The Sanity connector, listed in the Claude marketplace, does this. Its listing describes it in one line: "Create, query, and manage structured content in Sanity". The three verbs match her work. She can create new content, query what already exists and manage it, all directly from Claude. To get it, she opens the Sanity listing in the Claude marketplace and uses its "Add to Claude" link, which opens in a new tab.